**Reference: the delivery summary for an earnings update**

In Anthropic's anthropics/financial-services repository, the earnings-analysis skill prescribes a fixed summary to accompany a completed earnings update (a report on quarterly results). It is sent once the report has passed the "5-Minute Final Review", whose eight items are Page 1, Numbers, Citations, Estimates, Charts, Length, Hyperlinks and Timeliness. A report that clears all of them is ready for delivery.

```
[Company] Q[X] [Year] Earnings Update Complete

Results: [BEAT / INLINE / MISS]
- Revenue: $X.XB ([beat/missed] by $XXM or X%)
- EPS: $X.XX ([beat/missed] by $X.XX)

Key Takeaways:
■ [Takeaway 1]
■ [Takeaway 2]
■ [Takeaway 3]

Updated Estimates:
- FY[Year]E Revenue: $XX.XB (prior: $XX.XB, [+/-]X%)
- FY[Year]E EPS: $X.XX (prior: $X.XX, [+/-]X%)

Rating: [MAINTAINED / RAISED / LOWERED] [RATING]
Price Target: $XXX (prior: $XXX) - [+/-]XX% upside

Deliverables:
✓ 8-12 page earnings update report (DOCX)
✓ 8-12 embedded charts
✓ Updated estimates with old/new comparison
✓ Complete sources section with clickable hyperlinks
✓ [Optional: Updated XLS financial model]

File: [Company]_Q[X]_[Year]_Earnings_Update.docx
```

The verdict comes first, with variances for revenue and EPS (earnings per share). Three takeaways follow, then fiscal-year estimates beside their prior values and percentage change. The rating carries one of three actions, and the price target appears with its earlier value and the percentage upside.

Of the five deliverables, only the updated XLS financial model is optional. The page count and chart count in that list match what the final review confirms: a length of 8-12 pages, not 6 and not 15, and all 8-12 charts embedded, numbered and captioned. That review also spot checks 3-4 figures or tables for sources with clickable hyperlinks and tests 3-4 links with Ctrl+Click.